**Help desk replies: requests to undo something after Enterprise Frontier Safeguards**

These tickets came from a company with access to Enterprise Frontier Safeguards (EFS), which is in beta, mostly from teams on Claude Models on Google Cloud (Anthropic managed).

**Ticket 1: "I changed the workspace's settings. Are the old copies gone?"**
No. With EFS access, workspaces configured to retain data may keep copies of API requests and responses, in Anthropic-managed storage or in the company's own bucket. Reconfiguring the workspace or the organization afterward leaves existing copies where they are.

**Ticket 2: "Then let me read those copies."**
A team can read a copy in just two situations: it has connected **Safety Case and Transcript storage**, or Anthropic has flagged the copy for the team's review.

**Ticket 3: "Please disable Access Transparency. We never enabled EFS on this workspace."**
Access Transparency, the record of Anthropic personnel access to the data it covers, can't be disabled once on. EFS is only one of three triggers on this platform and on Claude Platform. Attaching a customer-managed key or turning off Anthropic Human Review for the workspace also turns it on.

**Ticket 4: "Our workspace is on Claude Platform on AWS. Is it reversible there?"**
It isn't. On Claude Platform on AWS, turning on EFS for a workspace or attaching a customer-managed key to it enables Access Transparency for that workspace, permanently. On all of these platforms, a company offering EFS to customers has different rules in the organization carrying that traffic.

**Ticket 5: "Where do I switch off the Compliance API?"**
A Claude Console organization with EFS can't turn the Compliance API off itself. Its parent organization, if any, and the other organizations under that parent don't inherit it.